**How long a `/project` choice lasts in Claude Code**

`/project` (Claude Code v2.1.345 or later, Enterprise plans) assigns a session's usage to a claude.ai Project, and the assignment holds until Claude Code restarts. A higher-precedence source, such as the `CLAUDE_CODE_ATTRIBUTION_PROJECT` environment variable, wins over it. Background sessions depend on the version. From v2.1.347 on, a background session keeps the Project across restarts. Before v2.1.347, moving the session to the background made the Project stop applying.